**Test plan: a history builder that inserts system messages for the Claude Messages API**

The component under test assembles `messages` for a homework tutor and inserts mid-conversation system messages, which are entries with `role` `"system"` that select models accept. These four cases cover positions that are easy to get wrong.

**Case 1: effort-only message after a plain assistant reply.** The message has empty content and only sets the effort level. Expect acceptance. It renders nothing at its position and may come first or follow any turn, as long as it lands after everything already sent.

**Case 2: the same message with a text instruction next to it.** Expect a 400 error at that position. Consecutive `system` messages are evaluated as a group, and one member with content brings the stricter placement rules to all of them. A plain `assistant` reply is not a valid predecessor for content.

**Case 3: tool change after a paused turn.** A paused turn is an `assistant` turn ending in a server tool result. The API takes `text` blocks there but refuses `tool_addition` and `tool_removal` blocks, which belong to the beta tool changes feature. The builder should hold the change, resume the turn, and send it in the next `system` message.

**Case 4: result-only arithmetic on Claude Sonnet 5.6.** A system message with instructions or reference text directly after such a question can lead `claude-sonnet-5-6` to a wrong answer, even where the position passes the placement rules. The builder should emit one user message with that text ahead of the question:

```json
{
  "role": "user",
  "content": "Round to two decimal places.\n\nWhat is 847 divided by 23? Give only the result."
}
```